**The `model` parameter on prompt-based stop hooks in Claude Code**

`model` is a parameter of Claude Code's prompt-based stop hooks that specifies a custom model for hook evaluation. It was added in version 2.0.41, released on November 14, 2025. The prompt-based stop hooks themselves were about two weeks older: Claude Code introduced them in version 2.0.30 on October 30, 2025, before the parameter existed.